Attendees at a gardening society's online talks complain that they have to keep dragging the caption box down to see the newest words. The society's webmaster, Ines, wants it to follow along by itself.

The React `LiveTranscription` example in the Zoom plugin (anthropics/knowledge-work-plugins) does this for the Zoom Video SDK for Web. It holds a reference to the scrolling `div` with `useRef<HTMLDivElement>`, then runs an effect whenever the `transcriptions` state changes. The effect sets the scroll position to the full content height, which moves the panel to the bottom.

```typescript
const containerRef = useRef<HTMLDivElement>(null);

useEffect(() => {
  if (containerRef.current) {
    containerRef.current.scrollTop = containerRef.current.scrollHeight;
  }
}, [transcriptions]);

// in the JSX
<div className="transcription-content" ref={containerRef}>
```

Interim captions also trigger it, since the component copies the array with `setTranscriptions(prev => [...prev])` on each interim update.